**Claude is active in a channel where nobody switched it on**

An admin may find Claude on in a Slack channel that stores no on/off choice. If the workspace and the organization's Slack defaults are also silent, the fallback of `true` explains it. A `false` stored at any of those levels changes the outcome, provided no nearer level stores a different value. The boolean in question is labeled **Enable Claude Tag in this channel** in claude.ai. The Claude Tag API (a Claude Enterprise beta) calls it `enabled`, or `Enabled` in C# and Go.